Anthropic occasionally retains a specific piece of customer content longer than the standard retention window allows, for instance when a safety review has confirmed that it is severely harmful and an open investigation requires it. An organization with Claude Platform's Access Transparency enabled can see when this happens, because preservation is logged. The record lands on the organization's Compliance API Activity Feed, and its event type is `cmek_preserve`.